**Surely one cleanup call removes a Managed Agents environment together with its sessions? I'd like to write less Go.**

They are separate calls in the Anthropic Go SDK. `client.Beta.Sessions.Delete` deletes a session, given its ID and an `anthropic.BetaSessionDeleteParams{}`. `client.Beta.Environments.Delete` deletes an environment, and only if no sessions reference it. So the environment call cannot be used to clear out sessions. To remove both, delete the sessions first and the environment afterward. In this example, `sessionIDs` is a slice holding the IDs of every session that uses the environment.

```go
for _, id := range sessionIDs {
    if _, err := client.Beta.Sessions.Delete(ctx, id, anthropic.BetaSessionDeleteParams{}); err != nil {
        panic(err)
    }
}
if _, err := client.Beta.Environments.Delete(ctx, environment.ID, anthropic.BetaEnvironmentDeleteParams{}); err != nil {
    panic(err)
}
```